Tidying up on a Friday, a web developer tried to remove a finished login fix from his Claude Code background jobs, but it stayed in the list.

Claude Code protects a background session whose worktree holds commits it can't confirm are saved elsewhere, since deleting the worktree would lose them. `claude rm` keeps the session and says why:

```text
kept 7c5dcf5d — its worktree is still at “/home/you/project/.claude/worktrees/fix-login”
  2 unpushed commits on “claude/fix-login”: a1b2c3d “Fix login flow” and 1 more. They exist on no remote, so deleting the worktree would lose them.
```

The first line gives the worktree's path, and the detail line names the branch and summarizes the commits. If Claude Code can't summarize them, the detail line reads `The worktree has unpushed commits`. In agent view, the session's row shows `not removed` with the same reason. This layout applies from v2.1.268.